`scripts/render_all.sh`, the render script of the `k12-lesson-plan-creation` skill in anthropics/k12-teacher-skills, reads the `documents[]` array in `lesson.json` and writes one editable `.docx` for each entry. Each file takes its name from the entry's `id`, giving names such as `lesson_plan.docx`, `student_materials.docx`, `observation_template.docx` and `source_packet.docx`. The script also writes `.html` and `lesson.json` working files.

```bash
bash scripts/render_all.sh lesson.json "$OUTPUT_DIR"
```